Three teams at a veterinary clinic chain send appointment notes to Claude: one in Java, one in PHP and one in Ruby. Each wrote its own function to clean up JSON schemas before a request, and the three functions have drifted apart.

All three are using structured outputs, a stable Claude API feature that makes Claude's response follow a JSON schema passed in `output_config.format`, on supported models such as `claude-opus-5-6`. The Claude SDKs can transform a schema for this feature, and the structured outputs SDK helpers documentation explains how the transformation works and which options Java, PHP and Ruby offer. Each team should compare its function against those helpers.

Rust shows one such transformation: running a schema through `anthropic::json_schema::transform()` before sending it moves constraints that the API doesn't support into field descriptions. A schema sent with unsupported features still in it returns a 400 error.